**Reading a tier log: why one Claude Haiku 4.5 service shows mixed values**

An engineer logs the assigned service tier for a chat-routing service written with the Python SDK. Her organization holds an existing Priority Tier commitment for Claude Haiku 4.5. Priority Tier is the Claude API's legacy prioritized tier, and commitments for it are no longer sold.

```python
import anthropic

client = anthropic.Anthropic()

message = client.messages.create(
    model="claude-haiku-4-5-20251001",
    max_tokens=1024,
    messages=[{"role": "user", "content": "Route this chat: where is my order?"}],
)
print(message.usage.service_tier)
```

*Morning: the log reads `priority`.* The call sets no `service_tier`, and it does not have to. Claude Haiku 4.5 is one of three non-Opus models with service tier support through the Messages API on the Claude API, alongside Claude Sonnet 4.6 and Claude Fable 5. Once a commitment exists, Priority Tier is what requests use by default.

*Noon: some calls succeed without the `priority` value.* Lunchtime volume has passed the committed tokens per minute. The API handles that overflow on its own by falling back to standard tier, the best-effort default, and no code change is involved. The `anthropic-priority-input-tokens-remaining` and `anthropic-priority-output-tokens-remaining` response headers show how much committed capacity is left. Requests assigned to Priority Tier also count against the regular rate limits, and one that would exceed them is declined.

*All day: the load-test script never logs `priority`.* That script adds `service_tier="standard_only"` to the same call. The value opts a request out of Priority Tier and confines it to standard capacity, which leaves the committed tokens for real chats.